**Update Deployment on Google Cloud (Anthropic managed): complete curl call**

Update Deployment, the beta Managed Agents endpoint that modifies a deployment, takes the following form on Google Cloud (Anthropic managed). The URL holds the project, the `global` location, the workspace and the deployment ID. A Google access token from application default credentials authenticates the call, and the body supplies a cron schedule that fully replaces the current one.

```bash
curl https://claude.googleapis.com/v1/projects/$ANTHROPIC_GOOGLE_CLOUD_PROJECT/locations/global/workspaces/$ANTHROPIC_GOOGLE_CLOUD_WORKSPACE_ID/invoke/v1/deployments/$DEPLOYMENT_ID \
    -H 'Content-Type: application/json' \
    -H 'anthropic-version: 2026-10-21' \
    -H 'anthropic-beta: managed-agents-2026-04-01' \
    -H "Authorization: Bearer $(gcloud auth application-default print-access-token)" \
    -d '{
          "schedule": {
            "expression": "0 9 * * 1-5",
            "timezone": "America/Los_Angeles",
            "type": "cron"
          }
        }'
```